Adding a customer-managed encryption key (CMEK) on Claude Enterprise is permanent: the key can't be removed from the organization or replaced. The addition also turns off or changes some features, and it does so for every user. An administrator who wants to try CMEK with an AWS KMS key before committing should do so in a separate organization.